Eight hundred Claude projects and 150 school names have to be matched up before term starts at a tutoring network. The developer's first draft launches every call at once and looks for a way to send many projects in a single request.

The Claude Admin API's project tag endpoints (beta, header `ce-project-tags-2026-10-09`) work one item at a time. A project tag is a tag key with a value; each `POST /project_tag_keys/{project_tag_key_id}/values` adds a single value to a key's list, and each `POST /projects/{claude_project_id}/tags` names a single project. Both paths are under `https://api.anthropic.com/v1/organizations/apps`.

This job therefore needs 150 calls for the names and 800 for the projects, plus any reads. All of them count toward the organization's Admin API rate limit. The developer should count requests up front, send them from a paced queue, and schedule enough time for the run.